An agent platform that Amara builds connects to dozens of third-party MCP servers, and she fears that asking an older one to run a request as a trackable background job will break the call. SEP-1686 (Tasks), the Model Context Protocol proposal created 2025-10-20, leaves room for a fallback. A receiver without task support ignores the task metadata in the request's `_meta` and processes the request normally. Such a receiver never sends `notifications/tasks/created`, the notification that otherwise announces a task is ready for polling. Amara's client can therefore start polling when that notification arrives, and without it simply wait for the response to the original request. Since SEP-1686 is a historical record of the experimental `2025-11-25` feature, she should check the current MCP specification for later changes.